Previews and the later HubSpot post both need a permanent image link, so the thumbnail from Canva's autofill response is never carried forward. Every successful candidate design is exported to a permanent PNG instead. One route passes the design ID to the Canva MCP tool `export-design`. The other calls `POST /v1/exports` with `format.type: "png"`, polls `GET /v1/exports/{job_id}` until it succeeds, and takes `urls[0]`. Anthropic's small-business plugin specifies this procedure in its canva-creator skill.